**Raising pass scores while cost holds**

An eval for a Claude-powered app might track a binary pass, a judged quality score and a float verbosity where lower is better, while the developer wants only the first pushed up with cost held. In hill-climbing (`/claude-api hillclimb`), the state file `_state.json` expresses both parts:

```json
"metrics": [{"id": "pass", "kind": "binary", "label": "Pass"}, {"id": "quality", "kind": "judge"}, {"id": "verbosity", "kind": "float", "better": "lower"}],
"goal": {"target": "pass", "direction": "higher", "hold": ["cost_usd"]}
```

The three scores are declared in `metrics`, and the target, direction and held field make up `goal`.